**Q: I'm new to this. I saw Claude open its own little browser inside the app on my laptop. Do I get that too when I use Cowork from my phone or at claude.ai?**

Yes, on one condition. What you saw is the browser built into the Claude Desktop app, and it's also available in Claude Cowork on web or mobile, but only when the desktop app is online. Browser use from those surfaces works through Claude Desktop, so keep the app open on your laptop when you want Claude to browse for a task you're running from your phone or claude.ai.

Cowork on web and Claude Mobile is offered on Pro, Max, Ultra and Team plans (in beta on Team), and on Enterprise plans when an owner enables it.